**Q: I heard the Zoom SDK lacks Bitcode support on iOS but that Apple no longer demands Bitcode anyway. Are both halves of that correct?**

Both are, according to the SDK Size Optimization guide in the Zoom plugin of Anthropic's knowledge-work-plugins repository. The guide states that the Zoom SDK does not support iOS Bitcode because of internal dependencies, and lists Bitcode among the approaches that do not work for trimming size. It then adds that Apple no longer requires Bitcode, noting Xcode 15+. For iOS size reduction, the guide recommends App Store App Thinning, which automatically delivers only the architecture slice each device needs when the app is distributed through the App Store.